**Compare the list with the tunnel's page** is the Owner's step in a Claude Enterprise MCP tunnel check, and it has two ordered cases. First comes an unknown certificate or token, which sends you to respond to a compromised tunnel. Second comes the discovery that your own certificate authority (CA) was revoked. The Owner acts on the first case that applies, if any, so an unknown item outranks a revoked CA.